**What follows a conversation when it is deleted or expires in Claude**

Deleting a conversation in a Team or Enterprise organization on Claude's legacy memory affects two things derived from it. One is kept next to the conversation data under the organization's retention policies and disappears together with the conversation: the chat summary. The other is a collection of insights across chats, stored with encryption at rest and linked to the conversations behind it, and it adjusts on deletion or when chats expire under an Enterprise plan's custom data retention period: the memory synthesis.